While setting up a recommendation agent for a German bookshop, a developer lists the shop's site `bücher.example.com`, a test machine called `stock.local`, and `co.uk` to take in every British publisher at once. All three entries are invalid.

Claude Managed Agents refuses several kinds of names in the `allowed_domains` and `blocked_domains` lists of `web_search` and `web_fetch`, answering with a 400 `invalid_request_error`:

- IP addresses in any form
- bare top-level domains and registry suffixes, such as `com` or `co.uk`
- single-label names, such as `intranet`
- `localhost`, and hosts ending in `.localhost`, `.local`, `.internal`, `.localdomain` or `.invalid`
- names with non-ASCII characters

The shop's own site can stay if it is rewritten in Punycode, the ASCII form that starts with `xn--`: `xn--bcher-kva.example.com`. The test machine cannot be listed under its `.local` name, and the British publishers must be named by their own domains.